**Q: Sign-in to Claude Desktop through our identity provider depends on the OS account broker, and some machines don't have it or it errors out. Is there a way for those people to finish signing in?**

Yes, through the browser. Claude Desktop v19.28495.1 (2026-12-15) added an option named `browserFallback` to two managed settings, `inferenceGatewayOidc` and `inferenceIdpOidc`. The option continues the sign-in in the browser when the operating system's account broker is missing or fails, which covers both situations you describe. Add it to whichever of the two settings your deployment uses. The notes for v19.28495.1 also covered 19.28495.0, a build that some computers got first.